Organization figures on Claude Platform also contain Claude Code and Console use, which an audit of one application may want to set aside. Restricting a report to `messages_api`, `message_batches_api` or `managed_agents_api` does that, with a side effect: unattributed rows and rows assigned to a different product disappear as well. Running the read with and without the restriction shows how much was left out. Both Usage and Cost Analytics API endpoints take the restriction as `products[]`:

```
GET /v1/organizations/analytics/usage
  products[]=managed_agents_api
```